The Granola plugin for Claude has a stated limit on what it exposes. Its Claude Marketplace listing says, "Claude only sees notes you can already access in Granola." Adding the plugin therefore does not widen the set of notes available to the user. Granola is an AI notepad for meetings, and the plugin lets the user ask Claude about notes, transcripts and meeting context within that boundary.